Two teams at an engineering consultancy disagree about who gets what from a particular integration in their Claude organization. The operations manager wants to see, role by role, what each one grants for that integration alone.

List Connector RBAC Roles, an endpoint of the beta Organization API on the Claude Platform, answers the question:

```
GET /v1/organizations/connectors/{connector_id}/rbac_roles
```

The endpoint lists what each of the organization's RBAC Roles grants for one Connector. The request is scoped by the Connector: the manager puts its ID in place of `{connector_id}`, and the path ends in `/rbac_roles`. One request covers all of the organization's roles for that Connector. Comparing grants across several Connectors means sending the request once for each Connector ID.